Lowered effort, one lever in an eval-driven cost-reduction search for a Claude app, does not break a fixed set of eval cases. Its failures shift from one run to the next. The explanation is summed up as "shallower thinking fails wherever the margin is thin." A list of failed cases from one low-effort run therefore does not identify cases that the setting always gets wrong.